**Q: I saw something called Wonder in the Claude marketplace. Is it one of those plugins where Claude can only look at my designs?**

No, Claude can change them too. Wonder is a plugin listed in the Claude marketplace for creating and editing designs with Claude, and the work happens on a canvas where every design is real code. Its listing describes that canvas as one that Claude can read and write to, so the access runs in both directions. Reading lets Claude inspect the designs already on the canvas, and writing lets it create new screens or edit existing designs in place. The listing sums the plugin up in one line: "Create and edit designs with Claude on a canvas where every design is real code."